**Q: A tool call got denied in a remote session, and I'm curious whether it timed out or a rule blocked it. Does the Compliance API tell me?**

Often, yes. In the "Retrieve remote session messages" endpoint, find the Control block (`type: "control"`) with `subtype` `permission_response`, which is the answer to the permission request, and read `reason`:

- `expired`: nobody answered in time.
- `no_user_present`: nobody was there to ask.
- `error`: the request could not be shown or answered.
- `policy`: a rule or setting refused the call.
- `stopped`: the turn was stopped.
- `other`: the remaining listed value.

A timeout therefore appears as `expired` and a rule as `policy`. The field is null on an allow, and also when the cause is not known. More values may be added.